**Comparison: your own Contributions and third-party work in the claude-code-playground CLA v2.2**

The Individual Contributor License Agreement v2.2 in Anthropic's claude-code-playground GitHub repository deals with two kinds of material. One is a Contribution, meaning an original work of authorship that a contributor intentionally submits to Anthropic, PBC. The other is work that the contributor did not originally create. Section 6 (Support and Warranties) speaks to the first kind, and section 7 (Third-Party Work) speaks to the second.

**Your own Contributions (section 6)**

- *Support.* The choice belongs to the contributor. The agreement says, "You may provide support for free, for a fee, or not at all," and it expects support only to the extent the contributor desires to provide it.
- *Warranties.* Unless applicable law requires otherwise or a written agreement says otherwise, the Contribution comes "AS IS". No express or implied warranty or condition of any kind attaches to it, and that exclusion covers, without limitation, title, non-infringement, merchantability and fitness for a particular purpose.

**Work created by someone else (section 7)**

- *Route.* A contributor who wishes to submit such work may send it to Anthropic, PBC apart from any Contribution.
- *Disclosure.* The submission identifies the full details of the work's source. It also identifies every license or other restriction the contributor is personally aware of, including but not limited to related patents, trademarks and license agreements.
- *Label.* The work carries a conspicuous marking that reads "Submitted on behalf of a third-party: [named here]".

The two sections point in different directions. Section 6 limits what a contributor is expected to provide or promise for their own work, whereas section 7 lists the steps that accompany a submission of another party's work: separate delivery, disclosure of origin and known restrictions, and a visible label.